**Q: Report generation in our agent is an async tool that can run ten minutes. Will a Messages API thread still be there when it finishes?**

Quite possibly not. A message thread (the `thread` field on `POST /v1/messages`, beta header `message-threads-2026-08-12`) keeps the conversation on the server only briefly: it expires 5 minutes after its last request, and each response the API stores restarts that clock. An async tool call that runs for minutes can outlast it. When you then send the call's late result, meaning the result delivered in a later request, the continue request returns a 404 with the code `thread_not_found`. At that point you replay: send the full conversation from your own copy in a new create request that includes the result.